A community theater's volunteer coordinator, Okoro, wants to sort the mailing list so that season-ticket news and audition notices reach different people. He also has a spreadsheet of several hundred new names and wonders whether the same tool can load them.

In the Poptin plugin for Claude, audience organization belongs to the `manage-poptin-audiences` skill. Through Poptin MCP, it creates, previews, updates and manages three things: segments, contact properties and subscription topics. Okoro could set up subscription topics for tickets and auditions, create a segment, and preview it before relying on it.

The spreadsheet is a separate matter. The skill's description says it is for audience organization, "not bulk contact import or campaign sending." It will not be the way to import his list, and sending campaigns falls to the plugin's `manage-poptin-email-campaigns` skill.